Firecrawl's rollout of Claude Tag, Anthropic's agent for team channels, began in the support and engineering Slack channels and in the channel for Firebrain. Firebrain is Firecrawl's internal collection of company knowledge, skills and tools. The team then connected GitHub and read-only BigQuery analytics. Each channel carries its own shared instructions and tool access, so a new teammate can tag Claude with no local setup.